**How many tools does the Drata plugin for Claude have, and how are they named?**

The Drata plugin's page in the Claude marketplace lists 24 tools. Every name starts with the prefix `Drata_`, followed by a verb and the kind of record involved. Five verbs appear: create, delete, get, list and lookup. `Drata_createRisk`, `Drata_deleteVendor`, `Drata_getCompany`, `Drata_listWorkspaces` and `Drata_lookupUserIdentity` give one example of each. Counted by verb, there are four create tools, four delete tools, three get tools, twelve list tools and one lookup tool, so half of the 24 are list tools. They act on records in the Drata platform.